`super().close()` belongs on the first line of a `close()` override in a Python driver for Claude's browser use tool (beta toolset); the TypeScript equivalent is `await super.close()`. Calling the base class first ensures that no call is still using the browser when it closes. Afterward the driver shuts down its backend, your own automation wrapper, unless that is already closed.

```python
def close(self) -> None:
    super().close()
    if not self.backend.closed:
        self.backend.close()
```